A product manager hands a contractor a target for a language-practice chatbot on the Claude API: "get TTFT down." Before changing anything, the contractor has to learn what the team means by it.

"TTFT," time to first token, is used in two ways. Anthropic's latency optimization guide uses it for the first token of any kind, thinking included. Many people use it for the first output after thinking, which the guide calls time to first visible output: the first text or the start of a tool call. When the model thinks first, the second can be many seconds later than the first.

The application's code or logs show which of the two it times. If the timer stops on the first token of any kind, it records the guide's TTFT. If it stops on the first text shown to the learner, it records time to first visible output.